**Q: I'm new to Anthropic's xlsx skill. Why does it push Claude toward older Excel functions instead of the newest ones?**

The reason is the recalculation step. Anthropic's xlsx skill, defined in `skills/xlsx/SKILL.md` in the anthropics/skills GitHub repository, has LibreOffice compute the formulas in a workbook. LibreOffice implements fewer functions than Excel does, and any formula it cannot evaluate stays without a value until Excel opens the file.

To avoid that gap, the skill tells Claude to prefer Excel-2007-era functions, naming `SUMIFS`, `INDEX`, `MATCH`, `IFERROR` and `SUMPRODUCT` as examples. These functions also need no prefix when the Python library openpyxl writes them into a cell, unlike the newer functions that the skill permits only with `_xlfn.` in front.